# Design Note: Where Each Part of a Managed Agents Session Runs

A security design for Claude Managed Agents (beta, header `managed-agents-2026-04-01`) starts with locations, because a different set of limits applies to each part. There are three places: Anthropic's servers, the sandbox, and your application.

**Anthropic's servers.** The agent loop runs here, bounded by the tool set, permission policies, and budget that you set. Session history is also kept here until you delete the session. What limits the history is the workspace's API keys, the Developer and Admin roles in the Claude Console, and session deletion. The `web_search` and `web_fetch` tools execute here too, not in the sandbox. Each is restricted by its own domain list and by your organization's web search and web fetch settings in the Claude Console. When the cloud environment is `limited`, the environment's allowed hosts apply to both tools as well.

**The sandbox.** This is where `bash` and the file tools run. In a cloud environment, every session receives an isolated Linux container of its own. Environment networking, the tool set, and permission policies determine what these tools can do.

**Your application.** Custom tools execute in your own application, so your code is what limits them. A custom tool's permission policy adds a limit only when your code acts on each call's outcome.

The placement is deliberate: the agent loop, session history, and vault secrets (credentials stored in a vault) stay outside the sandbox by design. When documenting a deployment, record one row per part with its location and its limits. The row for custom tools should point to the code that acts on each call's outcome.